**What to prepare before defining tools for a Claude support chatbot**

Before any tool is defined, a Python chatbot on the Claude API needs the library installed, a client object and a model to call. The Claude Cookbook customer service agent recipe of April 3, 2024 covers those needs in four lines:

```python
%pip install anthropic
import anthropic
client = anthropic.Client()
MODEL_NAME = "claude-opus-5-5"
```

The first line installs the `anthropic` library and the second imports it. Requests then go through `client`, built by `anthropic.Client()`, and the chosen model, `claude-opus-5-5`, is stored under `MODEL_NAME`.